For attacking a hard, research-level mathematics problem inside Claude Code and ending with a self-contained `proof.md`, Anthropic offers two skills. One problem, stated in full, goes in; all written material stays in a run folder, and Claude Code's web tools are switched off while the run lasts. The two skills are `/math-proof:solo` and `/math-proof:siege`, and they ship together in the Apache-2.0 plugin math-proof, found in the `claude-plugins-official` marketplace.